A chatbot already written against OpenAI chat completions could be used to evaluate Claude models from February 27, 2025. The developer supplied a different model name, API key and base URL, and nothing else in the integration had to change. The stated purpose was testing, and the support covered core chat completions functionality. Anthropic's feature for this was its OpenAI-compatible API endpoint.